**Using `claude --version` to diagnose `CLINotFoundError`**

`claude --version` is the check to run when a Python Claude Agent SDK application depends on `PATH` resolution to find the Claude Code CLI and fails with `CLINotFoundError`:

```
claude --version
```

The command has to work in the same environment that the application runs in. Success in your own terminal is not enough evidence, because processes launched outside the shell, such as from an IDE or a service manager, often run with a different `PATH`.